Backslashes and apostrophes deserve a look before you hand an SMTP password to self-hosted Claude Managed Agents on Docker Compose. A value like `mailpass\` is ruled out because it ends in a backslash, and so is any value where a backslash sits immediately before a single quote. A plain single quote is fine once escaped as `\'`. Write the result between single quotes in `.env`, assigned to `CMA_MAIL__PASSWORD`:

```text
CMA_MAIL__PASSWORD='your-password'
```